**Our nightly script will create one dream per agent, and we run many agents. I assumed preview features weren't throttled. Am I wrong?**

You are. Creating dreams is subject to the default rate limits while the feature is in research preview. A dream is the Claude Managed Agents job that reads an existing memory store and past sessions, then produces a cleaned-up store, and each `client.beta.dreams.create(...)` call in your Python script is a dream creation covered by those limits. Should the defaults prove too low for the number of agents you handle each night, the way to get higher limits is to contact Anthropic support at support.claude.com.